An office manager at an architecture studio, Dev, has been asked to get AI help into Excel for the two people who prepare project budgets. He does not know where the add-in comes from or whether the studio's Claude subscription is the right kind.

The product he needs is Claude for Excel, a sidebar that reads a whole workbook and helps people understand, repair and extend it. On the plan question, Claude for Excel is available on all paid plans, so a paid Claude plan is the condition to check. For installation, Dev should go to Microsoft AppSource and find the listing named Claude for Microsoft 365, which is where Claude for Excel is installed from. After installing, the budget staff open it with Ctrl+Option+C on Mac or Ctrl+Alt+C on Windows.